A language-tutoring app keeps its experiments and its live product in different Claude Console workspaces. A new hire is asked to let Claude reach a private vocabulary server as an experiment, and he is unsure whether the connection he creates will apply to the whole organization.

It will be tied to one workspace. With MCP tunnels on Claude Platform, a research preview feature that links Claude to private MCP servers, each tunnel belongs to a single workspace, so the order of clicks matters:

1. Open the MCP tunnels page at `platform.claude.com/workspaces/default/resources/mcp-tunnels`.
2. Choose the experiments workspace in the sidebar's workspace picker.
3. Click **New tunnel** and enter a name.

Before starting, he should check that his Claude Console role can manage MCP tunnels, since that role is a prerequisite.